`skills/get` returns the entry for one skill, identified by its URI, on a Model Context Protocol (MCP) server that declares the Skills Extension. SEP-2640 (created 2026-04-23, Final status) has every such server implement the method. Its reach is wider than the listing: it also covers skills that are absent from the result of `skills/list`, the method that enumerates a server's skills. A skill in this context is a directory with a `SKILL.md` that gives an agent workflow instructions.